Find Your Great is listed on the Claude marketplace under the tagline "Understand your work impact — ask about what you actually did, decided, and changed." According to that listing, it turns the work a person already does into a record of what they have actually accomplished. It connects to Slack, GitHub, Linear and the person's meetings, then works out three things: what the person worked on, what they decided, and what changed as a result.